A reviewer at an e-bike retailer flags a one-line Python comprehension that collects a user ID from every staff course record. It passed every test, so its author asks what could break.

The records are Claude Academy enrollments from the Admin API (Claude Enterprise only, not with HIPAA readiness enabled), and each names its member in `actor`. Anthropic can add types of actor, so code should confirm the type is `user_actor` before reading the actor's other fields, such as `user_id`. The guarded version in the Python SDK is:

```python
enrollments = client.organization.academy.enrollments.list(
    order_by="updated_at", order="asc", limit=1000
)

for enrollment in enrollments:
    if enrollment.actor.type == "user_actor":
        print(
            f"{enrollment.actor.user_id}: {enrollment.course_id} "
            f"({enrollment.status.type}, {enrollment.updated_at.isoformat()})"
        )
```

Inside the check, the loop prints the member, the course from `enrollment.course_id`, the state from `enrollment.status.type`, and the last change from `enrollment.updated_at.isoformat()`.